One of the line cooks at a family diner clocked in one morning and forgot to clock out. Nobody knows yet how long he worked, and the manager worries that the pay figure on her screen will look complete when a whole shift is missing from it.

The payroll-prep skill in Anthropic's Small Business plugin covers this case on its run sheet, the document an owner checks before approving payroll. When a shift has unknown hours, the skill tells Claude to say what the person's gross pay excludes. Without that note, the number reads as final and the owner approves an incomplete check. In the skill's sample, the flag under the employee's gross line names the day and the missing punch, then states the exclusion:

```
  FLAG  Thursday 3/12 — clocked in 6:40 AM, no clock-out. Hours unknown.
        Gross above excludes that shift.
```